**Does a passing daily check prove every IAM role on my EFS bucket works?**

*I believed Anthropic validated the whole setup each day, for every bucket we've registered. Is that accurate?*

Both parts of that belief are too broad. For customer-owned storage in Enterprise Frontier Safeguards (EFS, in beta), Anthropic checks a bucket before a workspace first uses it. After that, the once-a-day check covers each bucket that a workspace uses and each bucket that shows **Draining**, meaning no workspace uses it now but one did before. A pass also doesn't vouch for every role: the daily check can succeed while the bucket's IAM roles for Transcripts and Safety Cases are failing. Don't read a pass as evidence that those roles work.